To reproduce a result from an old ticket, a support engineer switches Claude Code from Claude Opus 5.5 to Claude Opus 4.8 on the Anthropic API. Her next request fails, and so does the one after it.

Fast mode is the reason. This high-speed, higher-cost configuration was removed for Opus 4.8 on November 30, 2026, and requests on Opus 4.8 fail while it is on. Switching to most unsupported models turns fast mode off, but Opus 4.8 behaves differently: fast mode stays on through the switch. It can also come back when her saved preference is on and per-session opt-in, the configuration that resets fast mode each session, isn't set.

To use Opus 4.8 at standard speed, she runs:

```
/fast off
```